`allowedWorkspaceFolders` in Claude Desktop on third-party (3P) should list the folders that users work in, such as `~/Documents/Claude`. It should not list the home folder or a folder that contains it, such as `/Users`. The home folder holds credentials and shell startup files, and Claude can read every listed folder whatever `mode` the entry sets. Setting `mode` to `ro` (read-only) on a home folder keeps Claude from changing it in tasks in the Claude tab, but not in Code sessions.